Claude Fable 5.2, Claude Mythos 5.2, Claude Opus 5.6, Claude Sonnet 5.6 and Claude Haiku 5.5 are the latest Claude models for which Anthropic publishes migration guides on Claude Platform. A migration guide explains how to move to a latest model from previous Claude versions. Each of these five models is therefore a documented migration target. Fable and Mythos appear together in one guide, whereas Opus, Sonnet and Haiku are handled in individual guides.